Editors at a grant-writing service were happy with the drafts that Claude Fable 5 produced; the finance team was less happy with the spend. As the service moves to Claude Fable 5.1, the developer wonders whether to aim for better drafts or cheaper ones.

Effort, the setting that trades intelligence against latency and cost, offers both directions. Claude Fable 5.1 improves on Claude Fable 5 at every effort level, and the gains are largest at the higher settings. At `medium`, its results roughly match Claude Fable 5 while costing less.

For routine drafts where the old quality was enough, the developer tests `medium`, and `low` as well, stepping down from the default `high` only where the service's own evals show quality holds. For the hardest proposals, where improvement matters most, the higher levels are where Claude Fable 5.1 pulls furthest ahead of its predecessor.